`CLAUDE_RUNNER_ORDER_ID` is the opaque idempotency key that a `spawn-runner` hook receives in Claude Code self-hosted environments (public beta on Team and Enterprise plans). It is unique per spawn request and safe for Kubernetes resource names. The hook must be idempotent on it: derive a deterministic resource name and let the platform reject the duplicate. Neither `CLAUDE_RUNNER_ACCOUNT_ID` nor `CLAUDE_RUNNER_SESSION_ID` is a dedup key. Every re-request for a session repeats the session ID with a new order ID, so a workload named by session ID isn't created again while the first exists.

```bash
name="runner-${CLAUDE_RUNNER_ORDER_ID}"
```